Per tool, the Claude API reads a definition field called `eager_input_streaming` to decide whether that tool gets fine-grained tool streaming, meaning its input is sent to the client as Claude generates it, with no server-side buffering. Give the field the value `true` on every user-defined tool that should behave this way, and enable streaming on the request too. The API skips validation of input delivered in this mode, so the client may end up with partial or invalid JSON.